**Workspace roles without the billing role**

Removing `"workspace_billing"` from the five values of `WorkspaceRole`, the full role type of the Claude platform's Workspaces API, leaves four roles: `"workspace_admin"`, `"workspace_developer"`, `"workspace_restricted_developer"` and `"workspace_user"`. The API defines a separate type for exactly this four-value set, so a value of that type is never the billing role. Its name is `NoBillingWorkspaceRole`.